# The deploy-checklist Skill in Anthropic's Engineering Plugin

Anthropic's knowledge-work-plugins repository on GitHub includes an Engineering plugin, designed primarily for Cowork, Anthropic's agentic desktop application, and also usable in Claude Code. One of its skills, deploy-checklist, generates a pre-deployment checklist so that a team can verify readiness before shipping. A user invokes it as a slash command and supplies a service or release name as the argument:

```
/deploy-checklist $ARGUMENTS
```

The skill's description names four occasions for using it. The first is being about to ship a release. The second is deploying a change that involves database migrations or feature flags. The third is verifying continuous integration (CI) status and approvals before going to production. The fourth is documenting rollback triggers ahead of time, meaning the conditions under which a deploy should be reverted.

The result is a Markdown document. Its heading carries the service or release name, and the next line records the date and the deployer:

```markdown
## Deploy Checklist: [Service/Release]
**Date:** [Date] | **Deployer:** [Name]
```

Four sections follow: Pre-Deploy, Deploy, Post-Deploy and Rollback Triggers.

The skill closes with three tips. It recommends running the checklist before every deploy, routine ones included, on the grounds that checklists prevent "I forgot to..." moments. It suggests customizing the checklist once by describing your stack and then reusing it. Its third tip is to include rollback criteria and to settle when to roll back before the deploy begins instead of during it.